The point in time at which a line ends is recorded in the Claude for Government tenant analytics CSV files, which come from the tenant admin portal's beta **Analytics** page. There are two candidates, and the earlier one is used: midnight following the line's last day, or the hour the figures have reached so far. Only the **This table** export skips that comparison and gives midnight every time. The column holding this value is `period_end_utc`.